Trying a second time to add a customer-managed encryption key (CMEK) on claude.ai doesn't mean starting from an empty form, because the dialog box comes back with the details from the failed attempt. Inside it, the checkbox has to be selected, followed by a click on **Continue** and a final click on **Add**. The way back into that dialog box is another click on **Add key**.